Winning AI search is the outcome that one Claude Marketplace vendor says it helps marketing leaders reach. Strategy, content systems, and multichannel execution are the three means it cites for doing so. The vendor is AirOps, and the statement appears in the listing for its Claude-powered product, the AirOps AI Marketing Platform.